**A conversation before the first Skills API upload**

A developer who had just written a custom Agent Skill (a folder with `SKILL.md` and its bundled files) sat down with the platform architect before uploading an improved version to the Claude API.

**Developer:** If I upload this, am I the only one who sees it?

**Architect:** No. Distribution through the Skills API is workspace-scoped, so an uploaded Skill is available to all members of the workspace. One exception to remember is Claude Models on Google Cloud (Anthropic managed), where sharing works differently.

**Developer:** Production won't notice until we ship application code, though.

**Architect:** That depends on the requests. A request that omits `version` for a Skill gets the latest version. If our production agents send requests like that, your upload changes what they run immediately, and so would an upload from anyone else in the workspace.

**Developer:** Should every environment name an exact version, then?

**Architect:** Production should be pinned to specific versions. Development and testing should use the latest versions, because their job is to validate your change before it is promoted to production.

**Developer:** My edit is only two sentences of instructions. Can you move the production pin this afternoon?

**Architect:** The size of the edit doesn't change the process. We treat every update as a new deployment, which means a full security review. The full evaluation suite also has to run before the new version is promoted.

**Developer:** So I upload, testing picks it up as the latest version, and production stays put?

**Architect:** Yes, provided production is pinned. Check that before you upload.